A freelance illustrator in Kolkata has just seen in her chat that her postpaid phone bill is due. She wants to settle it now and is looking for a way to pay within the conversation.

She is using MyBills AI, a Claude marketplace plugin that checks household bills in India, and with this plugin no payment happens inside Claude. When a bill is due, the reply closes with a link. That link opens the bill on recip.to, and recip.to is where the user pays. The illustrator's steps are to read the amount and due date in the chat, go to the end of the reply, follow the link, and complete the payment on recip.to. The chat handles the checking, and the payment takes place on that separate site.